One checkbox in the Claude Console's OAuth app creation flow commits your organization, because you select it on the organization's behalf. It comes after you fill in the app's values and before the final clicks that complete the form. What it accepts are the terms for signing in with Claude (beta), known as the Linked Identity Terms.